"PRs reviewed by Code Review" is one section of the Claude Code Review analytics dashboard at claude.ai/analytics/code-review. It gives the number of pull requests reviewed on each day of whichever time range is selected. The unit is pull requests per day; counts of review runs appear elsewhere, per repository, in the Repository breakdown section.